An agent working through a long research question may give up early unless it knows how much room it has. The Claude Messages API lets a developer state one cumulative output allowance that spans every turn and every compaction of the history, which lets Claude pace its work. The Claude Cookbook's Python harness does this for `claude-sonnet-5-5` under the `task-budgets-2026-03-13` beta. The field is `total` in `task_budget`, nested in `output_config`.

```python
request["output_config"] = {
    "task_budget": {"type": "tokens", "total": 3_000_000},
}
```